One Zod definition powers two features of a TypeScript podcast-guest scheduler, and it carries a custom `x-order` keyword for form layout. The feature that summarizes a guest's pitch works. The feature in which Claude calls a booking tool with `strict: true` fails with a 400 error naming `x-order`.

The difference lies in how the schema is sent. In structured outputs on the Claude API, most keywords outside JSON Schema are rejected. The TypeScript and Python helpers for JSON outputs (schema-shaped replies) move such keywords into `description`, which explains why the summary succeeds. Strict tools keep the keywords untouched, and so do raw schemas sent without a helper. In those two cases removal is the developer's job, so `x-order` must be deleted from the booking tool's schema before the request goes out. Claude 5.5 and earlier models follow some different rules and limits.